Unified Claude, once it is turned on for an organization on a Claude Team plan, changes how members begin working with Claude. Every conversation starts as a chat. Members no longer pick between chat and Claude Cowork at the outset, because Unified Claude joins the two in one conversation. This behavior applies after the feature is on for the organization, as Anthropic's changelog describes it.